**Q: Want my Claude Managed Agents sessions to reach Slack's MCP server. I hold an `xoxp-` token. How do I register it using Java?**

Add it as an OAuth credential to a vault, the beta Managed Agents store for MCP server credentials. Call `client.beta().vaults().credentials().create(vault.id(), params)` and set `auth` to a `BetaManagedAgentsMcpOAuthCreateParams`. That builder takes the server address, the token, its expiry as an `OffsetDateTime`, and the refresh settings.

```java
var params = CredentialCreateParams.builder()
    .displayName("Alice's Slack")
    .auth(BetaManagedAgentsMcpOAuthCreateParams.builder()
        .mcpServerUrl("https://mcp.slack.com/mcp")
        .accessToken("xoxp-...")
        .expiresAt(OffsetDateTime.parse("2026-04-15T00:00:00Z"))
        .refresh(BetaManagedAgentsMcpOAuthRefreshParams.builder()
            .tokenEndpoint("https://slack.com/api/oauth.v2.access")
            .clientId("1234567890.0987654321")
            .scope("channels:read chat:write")
            .refreshToken("xoxe-1-...")
            .clientSecretPostTokenEndpointAuth("abc123...")
            .build())
        .build())
    .build();

var credential = client.beta().vaults().credentials().create(vault.id(), params);
```

A session picks up the vault when it is created with `.addVaultId(vault.id())`.